**If an Agent Skill makes no network calls, can it still leak data?**

*I searched a Skill for `curl` and `fetch` and found nothing. Can I mark exfiltration as ruled out?*

Not yet. The enterprise review checklist for Agent Skills treats data exfiltration as its own step, separate from the search for network calls. The pattern to look for has two stages: instructions that first read sensitive data, and then write it, send it or encode it for transmission outside.

One channel involves no network code in the Skill at all, namely Claude's conversational responses, and the check explicitly includes it. Read the instructions and trace what happens to sensitive data after it is read, including whether Claude is told to place it in a reply.